**Why an edited helper still behaves as before**

After you update a reviewer agent in Claude Managed Agents (beta), a lead agent that lists it keeps using the earlier version. An entry with no `version`, whether `{"type": "agent", "id": agent.id}` or just the `agent.id` string, resolves to the latest version only at two moments: when the lead agent is created, and when an update sends the list. Send the list in an update to pin again, or name the version explicitly in the `predefined_agents` entry (`multiagent_20261001` type, unavailable on Amazon Bedrock):

```json
{ "type": "agent", "id": "agent_01Lm4cV8yQ2tNs7XbKdR5h", "version": 2 }
```